**If I message the agent after its turn stops, will that wipe out the scripts it had going?**

Usually not. On the primary thread of a Claude Managed Agents (beta) session with async tools, your message ends scripts at one kind of stop only: an `exhausted` error (a `session.error` with a `retry_status` of type `exhausted`) from outside a model request, other than those that belong to another stop type or that end scripts outright.

After a refusal, `billing_error`, the tool use or compaction limit, or another `exhausted` error from a model request, scripts stay open. At the budget, the message gets a 400 error. Even at that one stop, the message ends scripts only if it arrives before the thread goes idle, and a script waiting only on you survives; errors that come as a thread restarts follow separate rules.